A login token keeps the workspace binding that it received when it was minted, whatever later happens to the profile's config file. In the Anthropic CLI (`ant`), retargeting a named profile (a saved Claude API login) therefore needs a new token as well as a new setting. The setting comes from `ant profile set workspace_id wrkspc_01... --profile <name>`, which does not rebind anything already issued. The token comes from running `ant auth login` once more under that profile.